**Where Claude Code finds the managed MCP server list**

On Windows, Claude Code checks `C:\Program Files\ClaudeCode\managed-mcp.json` for an administrator's fixed set of MCP servers. A Mac uses `/Library/Application Support/ClaudeCode/managed-mcp.json`, while Linux machines and WSL both use `/etc/claude-code/managed-mcp.json`. The directory is spelled `ClaudeCode` on macOS and Windows but `claude-code` on Linux and WSL. In every case the file itself is named `managed-mcp.json`.